**Semantic-based chunking**

Semantic-based chunking is the most sophisticated way to divide documents for a RAG (Retrieval Augmented Generation) pipeline, including one built with Claude on Google Cloud's Vertex AI. It typically breaks text into sentences, measures their semantic similarity with NLP (natural language processing) techniques, and groups related sentences into coherent chunks. It can produce the highest quality chunks, but it is computationally expensive and more complex to implement. For most applications, simpler approaches work well enough.